Tens of thousands of lines of gameplay system architecture code, tasks lasting several hours, quick responses, and good results from less prescriptive prompts make up the list Epic gave after trying a new Anthropic model early. The model Epic credited with all of these was Claude Sonnet 5.5, and its remarks are published among the customer quotes on Anthropic's Claude Platform page.